Stage managers at a touring theater company want an agent to look up props and costumes. The inventory tools are at `mcp.internal.example.com`, a name that the company's developer administers and that resolves to a `192.168.0.0/16` address.

Self-hosted Claude Managed Agents reaches a private Model Context Protocol (MCP) server by name when that name appears in two settings: `mcp.allowed_hostnames` and `mcp.private_hostnames`. The second entry never includes a port.

```yaml
mcp:
  allowed_hostnames:
    - mcp.internal.example.com
  private_hostnames:
    - mcp.internal.example.com
```

The developer then applies the change. This is appropriate here because she controls the DNS records. A name should be listed as private only under that condition, since whoever controls the records can point the self-hosted server at other private addresses in the network.